A systems analyst set up one plant on NetSuite last month. Her next plant runs Infor M3, and she wants to know which parts of the profile will look different when she reviews it.

The Claude for Manufacturing plugin asks for the same answers in M3's terms. Per the `onboarding` skill's `erp-scope.md`, the ERP scope lines that differ with Infor M3 are Calls, Company / division, Facilities and Warehouses, Cost fields, Operation time unit, and Source of truth. Company and division are taken from the signed-in user. Some of the sample lines, with example values:

```markdown
- **Company / division:** 400 / AAA (from the signed-in user)
- **Facilities:** A01 - **Warehouses:** 001
- **Operation time unit:** minutes - confirmed 2026-11-06
- **Source of truth:** items, sales orders, work orders - Infor M3 connector
```

Operation times are not costed until the time unit is recorded.